**Questions and answers: what is inside Claude's code execution container?**

*Which Python version and platform does it use?*
The Claude API's code execution tool runs Python 3.11 in a secure Linux-based container. The architecture is x86_64, also called AMD64.

*How much memory, disk and compute are available?*
RAM is 5 GiB, workspace storage is another 5 GiB, and there is 1 CPU.

*What can Claude use for statistics and machine learning?*
The sandbox includes scikit-learn, statsmodels, scipy, numpy and pandas. For symbolic and numeric math it has sympy and mpmath.

*Can it draw charts?*
Yes, matplotlib and seaborn are pre-installed.

*Which libraries handle documents and data files?*
Spreadsheet and columnar work has openpyxl, xlsxwriter, xlrd and pyarrow. Word and PowerPoint files have python-docx and python-pptx, and images have pillow. The PDF-related set is pypdf, pdfplumber, pypdfium2, pdf2image, pdfkit, tabula-py, reportlab[pycairo] and Img2pdf.

*Are general helpers included?*
The Python utilities are joblib, pytz, python-dateutil and tqdm.

*What is available from the shell?*
Among the command-line tools are 7zip, unrar and unzip for archives, rg (ripgrep) and fd for searching, bc for arithmetic, and sqlite.

*Can Claude add a library that is missing?*
No. The container has no internet access, which rules out downloading or installing packages while it runs. Claude works with the pre-installed libraries only.